"How Anthropic secures its agents," a webinar scheduled for January 20, 2027, was to walk through the three layers that Anthropic says it stacks to secure AI agents. The first is the model and its safeguards. The second is what Anthropic calls "the controls you run," meaning controls operated by the user. The third is monitoring. The company starts from the assumption that any single layer can fail.